Before the agents and skills of Anthropic's anthropics/financial-services repository can run inside the Claude Microsoft 365 add-in, the add-in has to be deployed in the firm's tenant. That deployment is handled by a tool kept separate from the repository's agents and vertical plugins, serving as an on-ramp to them. The tool is the claude-for-msft-365-install plugin.